**Trade studies with little or no analysis**

A trade study can still be produced when no analysis has been run, provided that it is labelled honestly. In the claude-for-manufacturing plugin, `trade-study-report` handles that case by scoring on judgment and marking the whole study as judgment-based. Partial analysis is treated differently: each option that lacks results has its gap reported, and no score is ever imputed to fill it. Which path applies depends on how many rows carry the `analysis_results` field, according to the plugin's variant manifest contract.